Whether Claude Desktop is held to a third-party setup (`3p`), held to Claude.ai sign-in (`1p`), or left to each person's choice at sign-in (`any`) is decided by one enum key, `deploymentMode`. Versions before 4.16336.0 do not read it. Only two places can carry the value: an MDM (mobile device management) profile and the local configuration file. Returning it from a bootstrap server has no effect, and the Admin Console does not offer it.